**Which token-saving feature to add first to a Claude agent**

A developer whose AI agent sends oversized requests to Claude should first find out where the tokens are going. If they go to definitions of tools that most requests don't use, the first feature to add is tool search. If old tool results that Claude is finished with fill each request, the starting point is context editing, a beta feature. If the tokens go to results that Claude never had to read, the match is programmatic tool calling. Once the best match is in place, either of the remaining features can follow when it suits the agent too.